**Q: Zoom Docs file permissions: what do I request to create, read, edit and delete files through the API?**

Each File Management endpoint in Zoom Docs is listed with two granular OAuth scopes, one plain and one ending in `:admin`. The Zoom plugin's `granular-scopes.md` reference, in Anthropic's knowledge-work-plugins repository, gives these pairs:

| Endpoint | Scopes |
|---|---|
| Create a new file | `docs:write:file`, `docs:write:file:admin` |
| Modify metadata of a file | `docs:update:file`, `docs:update:file:admin` |
| Get metadata of a file | `docs:read:file`, `docs:read:file:admin` |
| List all children of a file | `docs:read:list_children`, `docs:read:list_children:admin` |
| Delete a file | `docs:delete:file`, `docs:delete:file:admin` |

The read and update rows concern a file's metadata, and listing children has its own `list_children` scope.